# Interview questions on Claude API data retention, with model answers

**Explain zero data retention on the Claude API in two sentences.**
Zero data retention (ZDR) keeps customer prompts and responses from being stored at rest once the API response has been returned. The exception is storage needed to comply with law or combat misuse.

**How long could a misuse-related exception last?**
If Anthropic's automated trust and safety systems flag a chat or session, Anthropic may retain the inputs and outputs for up to 2 years. This holds under ZDR and under HIPAA arrangements, and so does retention that the law requires.

**Contrast ZDR with HIPAA readiness.**
HIPAA readiness permits retention, with safeguards for protected health information (PHI). It was designed as an alternative to ZDR for organizations handling PHI, so such an organization does not need both. The feature sets that the two arrangements cover are different.

**Does a plain Messages API call fit both?**
Yes. A standard `/v1/messages` call qualifies for Legacy ZDR, for Enterprise Frontier Safeguards (EFS) ZDR, which is in beta, and for HIPAA readiness. A strong answer adds that features on the endpoint vary: context editing through `context_management` qualifies for ZDR only, while `code_execution` and `thread` qualify for neither ZDR nor HIPAA readiness.

**A colleague avoids every feature rated "Yes (qualified)" because the organization has Legacy ZDR. Is that necessary?**
No. Those features can be used under a Legacy ZDR arrangement. What they retain is a minimal, documented set of technical data, which excludes the prompts and Claude's outputs.